**The context report's `agents` list looks incomplete: no built-in subagents. And `skills` is sometimes undefined. Did I break something?**

Both are expected in `SDKContextUsage`, the TypeScript Agent SDK's structured `/context` report. The `agents` array covers custom subagent definitions only and doesn't list built-in subagents. Each entry has `agent_type`, `tokens`, and a `source` identifier such as `projectSettings`, `userSettings` or `plugin`.

The `skills` array is optional and is left out when no skills contribute tokens. When present, it has an entry for each skill in the skill listing, with `name`, `source` and `tokens`, plus `plugin_name` for plugin skills. Guard against the missing case:

```typescript
// usage is an SDKContextUsage
const skills = usage.skills ?? [];
```